The Zoom Video SDK UI Toolkit is Zoom's set of ready-made video conferencing components for web apps. The pre-built video UI guide in the Zoom plugin, found in the partner-built folder of Anthropic's knowledge-work-plugins repository, lists its out-of-the-box media features. The video grid offers gallery and speaker views and switches between them automatically. Audio controls cover mute/unmute, device selection and background noise suppression. Video controls cover camera on/off, device selection and virtual backgrounds. Screen share lets a participant share a screen or window, with annotation support.